An IT operations analyst at a university has been asked for a table of the access roles in the school's Anthropic organization, including when each one appeared and when it last changed. She wants to know which columns she can fill. In the Anthropic Terraform provider (public beta), the `anthropic_beta_rbac_roles` data source returns an `items` list, and each entry carries five read-only attributes: `created_at`, `display_name`, `id`, `source` and `updated_at`.

Her two date columns come from `created_at`, which says when the RBAC Role was created, and `updated_at`, which says when it was last updated. Both are strings in RFC 3339 datetime format. The other three give the role's name, its ID, and whether it is built-in or custom.

```hcl
data "anthropic_beta_rbac_roles" "all" {}

output "role_dates" {
  value = [for r in data.anthropic_beta_rbac_roles.all.items : [r.id, r.created_at, r.updated_at]]
}
```